Discovering what you have not yet told or figured out for a coding agent is a repeated activity that spans the time before implementation, the implementation itself and the period afterward. That was how one author described working with Claude Fable 5, calling these gaps "unknowns" and the work of finding them iterative. The account appeared on claude.com on July 6, 2026, under the product Claude Code, with the title "A field guide to Claude Fable 5: Finding your unknowns."